Halfway through a database migration, stopping would leave tables in a mixed state. Oluwaseun, who runs an MCP server that exposes migrations as a tool, wonders whether he must kill the process whenever a client asks him to abort.

He does not have to. In the MCP Tasks Extension (SEP-2663, created 2026-04-27, Final), where a server can return a task handle for a `tools/call` and finish the work later, cancellation is cooperative. A `tasks/cancel` request signals what the client wants, and the server decides whether and when to honor it. The server's only obligation is to acknowledge the request, with an empty result whose `resultType` is `"complete"`. Stopping the work is not required.

Oluwaseun can acknowledge right away and let the migration run on. Clients must allow for this, because a transition to `cancelled` is not guaranteed. Requirements changed after finalization are in the current MCP specification.